**After handling a restart from Claude's bash tool, should I restore the old env vars and directory so nothing seems lost? I thought restarts were supposed to be seamless.**

A restart is meant to produce a clean session. When the Claude API bash tool sends the input `{"restart": true}`, your application does three things: it kills the shell process, starts a new one, and returns a `tool_result` block confirming that the restart happened. The fresh session carries over none of the previous working directory, environment variables or running processes. So if an earlier command moved into a subfolder, exported a variable or left a background job going, expect all of that to be gone for the commands that follow the restart.